**Publishing a private GitHub repository of plugins to colleagues**

Henrik is the Owner of a small architecture studio's Claude organization. A developer has told him that the studio's plugins are ready in a private github.com repository, and he wants staff to see them this afternoon.

He needs organization plugin sync on claude.ai. The repository serves as a marketplace, meaning it lists the plugins in `.claude-plugin/marketplace.json`. For a private or internal repository, the steps are these:

1. Open **Organization settings**.
2. On the **Plugins & skills** page, select **Add**, then **Sync from GitHub**. On the **Plugins** page, select **Add plugins**, then **Sync from GitHub**.
3. If the dialog shows **Connect to GitHub**, select it and authorize.
4. Choose the repository.
5. Check that **Sync automatically** is on.
6. Choose the **Default access** for the plugins.
7. Select **Create**.

The Claude GitHub App must have access to the repository.